# Decision Guide: Interpreting a tfcompat Result for the Anthropic Terraform Provider

tfcompat, the breaking-change check in the `anthropics/terraform-provider-anthropic` repository, compares two builds of the provider. The base build comes from the branch that a change targets, and the head build contains the change. The tool's exit code tells you which of three outcomes occurred.

**If the exit code is 0,** tfcompat judged the change compatible. The check has limits, however, and there are things it cannot detect. Those are explained in `tools/tfcompat/README.md`, which also describes how the check works.

**If the exit code is 1,** one of two things happened:

- *tfcompat found a breaking change.* The check fails when the head build rejects, replaces, or changes something that the base build did not reject, replace or change.
- *tfcompat met a path that it could not test.* An untestable path produces the same code as a detected break.

The number alone does not separate these two cases.

**If the exit code is 2,** the tool could not run. This code reports on the tool itself. It is neither the compatible result of code 0 nor the finding of code 1.

**If the question is whether tfcompat would catch a given kind of change,** an exit code will not answer it. Read `tools/tfcompat/README.md`, the file in the repository that covers the check's workings and what falls outside its detection.